Femi, a freelance developer, opened the lists in Claude Code for VS Code and had to scroll past entries he never used: older models, and claude.ai connectors that he had never set up. After updating, he noticed that the lists were shorter and wondered whether those entries had been removed.

They had been folded away. In Claude Code 2.1.334 (December 1, 2026), lists in the new look of the VS Code extension began folding older models under "More models". The claude.ai connectors that you never connected were folded behind one row.

If Femi needs an older model for a client's project, "More models" is where to look. If he decides to use a claude.ai connector for the first time, it is behind the single row that holds the never-connected ones. This folding was an improvement to the new look specifically.